Dmitri is wiring up a search panel for a company intranet. He plans to send an extra request every time a list of results appears on screen, just to note that people had the results in front of them, and he wonders whether that traffic is needed.

The Glean `/rest/api/v1/feedback` endpoint does have an event for this. In the Glean API reference that ships with the enterprise-search skill in Anthropic's claude-tag-plugins repository, `SEEN` marks an impression only, meaning the result was shown. It carries no judgment about whether the result helped.

The reference calls `SEEN` usually unnecessary, because backends record impressions at search time. Dmitri can usually skip it and send the events that say something about usefulness instead: `UPVOTE`, `CLICK` or `VIEW` for a result that was read and relied on, and `DOWNVOTE` or `DISMISS` for one that was rejected.